**Q: How do I stop raw video capture in the Zoom Windows Meeting SDK?**

Two calls do it, in order. First unsubscribe from the user's video stream with `unSubscribe`, then end raw recording with `StopRawRecording()`. The Zoom plugin's raw video capture guide guards each call with a check that the pointer is non-null:

```cpp
// Unsubscribe from video stream
if (videoHelper) {
    videoHelper->unSubscribe(userId, RAW_DATA_TYPE_VIDEO);
}

// Stop raw recording
if (recordingCtrl) {
    recordingCtrl->StopRawRecording();
}
```

Here `videoHelper` is the object that holds the raw video subscription, `userId` identifies the participant whose video was being captured, and `recordingCtrl` is the `IMeetingRecordingController` pointer. Note the capital S in `unSubscribe`.